CLUE (Claude Looks Up Evidence), Anthropic's detection and response platform, treats non-determinism as a feature. Anthropic contrasts this with traditional security tooling, which treats inconsistency as a bug. In CLUE, the same alert might get investigated differently on different days. Anthropic considers that fine, because sometimes the second path finds something the first missed.